To make the coding agent build something other than the default Canopy app, you first give it a folder of instructions. A full project specification is mandatory and goes in `BUILD_PLAN.md`. You may also add a sample test for the agent to imitate, saved as `EXAMPLE_TEST.txt`, and debugging tips particular to that project, saved as `DEBUGGING_GUIDE.md`. In Anthropic's Long-Horizon Coding Agent Demo (anthropics/riv2025-long-horizon-coding-agent-demo, made for AWS re:Invent 2025 and now archived and unmaintained), all three sit in a directory named after the project, `prompts/{PROJECT_NAME}/`.